Syntax errors and linting violations in Ruby code can be surfaced inline while working in Claude Code. This reporting comes from the analysis features of a plugin that connects the Ruby Language Server, and it is listed next to formatting support that runs on save or on demand. The Claude marketplace lists that plugin, which builds on Shopify's open-source implementation, as Ruby LSP.